A procurement analyst is relieved that a helpdesk vendor's contract never mentions AI training, until he notices it points to the vendor's website policies. The saas-msa-review skill in Anthropic's claude-for-legal commercial-legal plugin warns that training rights can be granted implicitly when a SaaS contract incorporates the vendor's privacy policy or terms of service by reference, since the vendor may be able to add them through a unilateral policy update. It calls "The parties agree to the Provider's Privacy Policy as updated from time to time" a training-rights grant waiting to happen.

The skill tells Claude to watch for two further routes. One is a "service improvement" or "analytics" catch-all. The other is a "usage data" definition that carves logs and telemetry out of the Customer Data definition, so that the data-use restrictions don't apply to them.